**Can I have `/claude-api cost-optimize` jump straight to recommending a model?** *That's the only answer I'm after.*

The command runs its steps in order, and model choice is one of the tradeoff levers that come last. It begins at Step 0, which establishes the scope, the quality bar and the baseline cost per task. The workflow examines request shape, caching, loop structure, output, batching, effort and model, taking the quality-neutral savings before anything that trades away intelligence. Step 3 is the validation loop, where a change is tested on your project. Step 4 closes with two deliverables: the cost profile and the changes. Along the way it presents the profile, a ranked plan and its findings, and it asks you for context where the repository lacks it.